**Alias or pinned snapshot?**

While setting the model value in a deployment config, a developer may run into the terms "alias" and "pinned snapshot" and want to know how each relates to an ID like `claude-opus-5-6`, the Claude API identifier for Claude Opus 5.6. Claude Platform answers this on a dedicated documentation page at https://platform.claude.com/docs/en/about-claude/models/model-ids-and-versions. Its title is "Model IDs and versioning," and it describes how all three naming mechanisms operate.